# Design note: verifying the Claude Code signing key in apt, dnf, and apk

A team that provisions several Linux distributions needs one rule and three procedures. The rule is that every Claude Code package repository, whether on the `stable` or the `latest` channel, is signed with the Claude Code release signing key, and the key gets verified before it is trusted. The procedure varies with the package manager.

| Package manager | Distributions | How the key arrives | Check |
|---|---|---|---|
| apt | Debian, Ubuntu | You download it | GPG fingerprint |
| dnf | Fedora, RHEL | dnf downloads it on first install | Fingerprint prompt |
| apk | Alpine Linux | You download it | SHA-256 checksum |

**apt.** Before registering the repository, run `gpg --show-keys /etc/apt/keyrings/claude-code.asc` and expect no fingerprint other than `31DDDE24DDFAB679F42D7BD2BAA929FF1A7ECACE`. The check also catches two setup faults. The messages `No such file or directory` and `no valid OpenPGP data found` indicate a failed or wrong download, which calls for confirming access to `downloads.claude.ai` and downloading again. `Permission denied` indicates a key only root can read. apt reads the key as a non-root user and would fail with `is not signed`, so run `sudo chmod a+r /etc/apt/keyrings/claude-code.asc`.

**dnf.** The file `/etc/yum.repos.d/claude-code.repo` sets `gpgcheck=1` and `gpgkey=https://downloads.claude.ai/keys/claude-code.asc`. When `sudo dnf install claude-code` first prompts, compare the fingerprint with `31DD DE24 DDFA B679 F42D 7BD2 BAA9 29FF 1A7E CACE` before accepting.

**apk.** Alpine uses a different key file, fetched with `wget` from `https://downloads.claude.ai/keys/claude-code.rsa.pub` into `/etc/apk/keys/claude-code.rsa.pub`. Running `sha256sum /etc/apk/keys/claude-code.rsa.pub` should report `395759c1f7449ef4cdef305a42e820f3c766d6090d142634ebdb049f113168b6`.